Fallback credit recovery (beta) in the Claude Python SDK sends a request, and on refusal loops over (messages, token) attempts against a fallback model. Success breaks the loop, `anthropic.BadRequestError` moves on, and the final failure is re-raised. This shortened version omits the attempt that continues the partial response, which would come first.

```python
client = anthropic.Anthropic()
messages = [{"role": "user", "content": "How do I prevent buffer overflows in C?"}]

def send(model, messages, token=None):
    return client.beta.messages.create(
        model=model,
        max_tokens=1024,
        cache_control={"type": "ephemeral"},
        messages=messages,
        fallback_credit_token=token or anthropic.omit,
        betas=["fallback-credit-2026-07-01"],
    )

response = send("claude-opus-5-5", messages)
details = response.stop_details
if details and details.type == "refusal":
    token = details.fallback_credit_token
    attempts = [(messages, token)] if token else []
    types = {block.type for block in response.content}
    if types.isdisjoint({"server_tool_use", "mcp_tool_use"}):
        attempts.append((messages, None))
    for index, (retry_messages, retry_token) in enumerate(attempts, start=1):
        try:
            response = send("claude-opus-4-8", retry_messages, retry_token)
            break
        except anthropic.BadRequestError:
            if index == len(attempts):
                raise
```